**Reading an AI security server's traffic after Check files is turned on**

An engineer at a Claude Enterprise organization runs the AI security server for Inference hooks. File checks (beta) were just enabled for uploads on claude.ai, with **Send file content** off. These are her observations and their explanations.

*A new kind of request arrives at the existing endpoint.* It is a file frame, the request that Anthropic sends for a file check. File checks use the same endpoint, signing secret and **Failure handling** setting as prompt checks. Shadow mode, the rollout percentage and **Limit by role** apply to them too.

*The frames contain no file content.* Content appears only when **Send file content** is on. A frame still holds the file's metadata and sensitivity labels, along with the app that the member used.

*Some frames lack an email address, group names or a conversation ID.* The member's ID, email address and group names are each sent when available, and the conversation ID is sent only if the app supplies one. Her rules need to tolerate their absence.

*Microsoft Purview sensitivity labels (MIP labels) show up anyway.* Anthropic reads the labels and includes them, so her team can act on a label without inspecting the full file.

*Pasted text never produces a frame.* Pasted text, voice text, and plain text or code files that the app reads itself travel with the message and get no file check. Only a prompt check can see them, so **Check prompts and tool calls** stays on next to **Check files**. Of a long text, the prompt check might see only part, or nothing.